A QA tester for a live-auction site files two bugs against its Zoom web video. In the first, 720p works but 1080p doesn't. In the second, HD looked fine on the developers' machines and disappeared after deployment.

Both symptoms appear in the troubleshooting table of the HD video resolution guide in the partner-built Zoom plugin for Claude (anthropics/knowledge-work-plugins repository). For the first, the guide points to the rule that only one 1080p stream is allowed, so the team should check how many streams are running concurrently. For the second, it names different CORS headers between development and production as the cause, and the remedy is to verify the headers that production sends.

The tester can route one ticket to whoever manages stream subscriptions and the other to whoever configures the production server.